One household has a thermostat and a door lock, another has only lights. A smart-home assistant on the Claude API therefore assembles its tool definitions from each customer's devices in Python:

```python
tools=build_tools(user)
```

All customers receive an identical, long system prompt, but costs show that nothing is shared between them. The cause is render order. The prompt renders as `tools`, then `system`, then `messages`, so tools sit at position 0. Prompt caching is a prefix match, and when the tool set varies per user the prompts differ from the very start, which means nothing caches across users, not even the common system prompt.

To share the cache, the developer sends one fixed tool set to everyone, serialized deterministically by sorting on name, and describes the household's devices in message content instead.